Research preview is the more limited stage, inside the Claude Managed Agents beta, where MCP tunnels and dreaming currently sit. Enabling either feature starts with an access request at https://claude.com/form/claude-managed-agents. That sets them apart from general use of the agent harness, which organizations without HIPAA readiness enabled can begin on cloud or self-hosted sandboxes without applying, given credentials and a beta header on each request.